After a `SIGKILL` or an out-of-memory (OOM) death, empty files or directories may be left on a Linux host at paths whose writes were denied, and the user has to delete them. Automatic clean-up is not attempted, since a leftover looks the same as the user's own empty file or as a mount point of another sandbox still running. Subsequent commands just bind it read-only. The leftovers are the mount points Anthropic Sandbox Runtime (srt) made for absent `denyWrite` paths.